**Testing the hybrid Retriever**

The hybrid `Retriever` in Claude Academy's Building with the Claude API course, which merges vector (semantic) and BM25 (lexical) search, is tested with the query "what happened with INC-2023-Q4-011?". It returns the cybersecurity analysis (Section 10) first, software engineering (Section 2) second and legal developments (Section 5) third. Vector-only search had put financial analysis (Section 3) in second place instead of the more relevant software engineering text. The test demonstrates that combining semantic and lexical search can overcome the limitations of either approach used alone.